`claude doctor` finds the settings errors that stop Claude Code plugins from auto-updating in the desktop app's local sessions. Run it in a terminal opened in the session's folder. Once you have changed your settings or the auto-update configuration, quit the desktop app and reopen it.

```shell
claude doctor
```